UI State and Components are the two core terms in the UI State and Components Specification, a design document for the email-agent demo in the anthropics/claude-agent-sdk-demos repository. UI State refers to persistent, structured data that represents application state, with expenses, packages and tasks as examples. Components refers to React components whose job is to render UI State in the email agent's chat interface.